A solo founder has spent two evenings on a meeting bot for Windows that is built on the Zoom Windows Meeting SDK. She has read the SDK logs, printed output from every callback, confirmed her SDK version and compared her code with a working authentication example. The fault remains, she has no colleague to ask, and she wants somewhere else to turn.

For developers in her position, the Windows Meeting SDK troubleshooting checklist in the partner-built Zoom plugin, published in the GitHub repository anthropics/knowledge-work-plugins, points to the Zoom Developer Forums at https://devforum.zoom.us/. Checking the forums is the fifth and last of its fallback steps, after the four that she has already taken.

The same checklist sends developers to that address in one more specific case: when error code `105035`, caused by re-signing protected SDK files, persists without any re-signing.